**We're adopting programmatic tool calling, and one step takes about two minutes. Can it run in a single cell?**

No. With programmatic tool calling in Claude's code execution tool, each REPL cell is limited to 90 seconds of wall-clock time, and a two-minute step goes past that. Plan the work so that every cell finishes inside 90 seconds.

The cell limit comes on top of the general one. Any code execution tool call that runs longer than the maximum execution time returns the error code `execution_time_exceeded`, whether or not programmatic tool calling is involved.

Programmatic tool calling needs `code_execution_20260120` or later. It isn't available on Claude Haiku 4.5, where the newer versions behave like `code_execution_20250825`.